**Q: So the privilege header stays off the outgoing demand letter but goes on the checklist and intake?**

Yes. Under the demand-draft skill in the claude-for-legal litigation-legal plugin, the drafted demand letter is an external deliverable that is sent to the counterparty, so it must not carry this header:

```
PRIVILEGED & CONFIDENTIAL — ATTORNEY WORK PRODUCT — PREPARED AT THE DIRECTION OF COUNSEL
```

The post-send checklist (`checklist.md`) and the intake file (`intake.md`) are treated differently. Both are internal work product, and both do carry the header.